According to the interview-prep skill in Anthropic's human-resources plugin, an interview plan has four components. The first is the role competencies, the second is a question bank, the third is a scorecard and the fourth is a debrief template. The skill describes each one under the heading "Interview Plan Components".